Update Workspace in the Claude API can be called with curl. The Workspace ID goes in the URL, the API key goes in a bearer `Authorization` header, and the changes go in a JSON body. This call sets the Workspace's Anthropic Console color, its name and two tags, using `anthropic-version` `2026-10-21`:

```bash
curl https://api.anthropic.com/v1/organizations/workspaces/$WORKSPACE_ID \
    -H 'Content-Type: application/json' \
    -H 'anthropic-version: 2026-10-21' \
    -H "Authorization: Bearer $ANTHROPIC_API_KEY" \
    -d '{
          "display_color": "#6C5BB9",
          "name": "Workspace Name",
          "tags": {
            "env": "prod",
            "team": "platform"
          }
        }'
```